"Model Context Protocol" (MCP) is the seventh module of the Claude Academy course "Claude with Google Cloud's Vertex AI." It covers MCP clients, defining tools with MCP, the server inspector and implementing a client. Further lessons address defining resources, accessing resources, defining prompts and using prompts in the client. An MCP review lesson and a quiz complete the module.